**Requiring a fallback to be fast or not run at all**

Some applications would rather keep a refusal than wait for a standard-speed answer from a fallback model. Claude API server-side fallback supports that, at a price: if your fast mode limit on the fallback model is 0 or used up, the earlier refusal is what comes back, and naming a model that has no fast mode makes the entire request fail with a 400 error. The setting behind this is `speed: "fast"` on the fallback entry itself, as opposed to the request's top-level `speed`.